# Briefing: who does what in a Claude Managed Agents dynamic workflow

**Status.** Anthropic released dynamic workflows for Claude Managed Agents on October 9, 2026. At release the feature was in beta on the Claude Platform, listed for the API account type, under the `managed-agents-2026-04-01` header. A dynamic workflow is a way for an agent to take on work that comes in many pieces.

Responsibility is split among three parties.

**The developer** turns the feature on through the agent's `multiagent` field and supplies the guidance on timing. That guidance belongs in the system prompt, which is where the developer tells the agent when to start a run.

**The agent** writes the program. Its code sends many agents out in phases and afterwards merges the results they return.

**The server** executes what the agent wrote. It runs the program in the background, and that execution is called a workflow run.

**Reporting.** A workflow run reports through `workflow_run.*` events, and these arrive on the event stream of the session.

A team planning to use the beta can sort its questions by party. When a run should begin is stated by the developer in the system prompt. How agents are dispatched and their results merged is set out in the program the agent writes. Running that program is the server's job, and it takes place in the background.